**A download fails although the link works in a browser**

Grace writes the Claude connector for a laboratory's data archive. Her tool estimates each file's length and reports its checksum in hexadecimal. The links open fine for her, yet Claude's downloads fail.

File downloads use the experimental MCP File Uploads and Downloads extension (expect breaking changes), and the download fails if the bytes don't match the target's `size` or `digest`. A target is the entry describing one file in the result's `_meta`. Grace corrects three fields. `size` must be exact, and `mimeType` must be the file's real type. `digest` is the SHA-256 of the whole file, written in base64url with no padding:

```json
{
  "mimeType": "text/csv",
  "size": 20971520,
  "digest": {
    "algorithm": "sha-256",
    "value": "Oc8Nw8lkNGMsrnY87ttPsxM_LQMU2sEeeLbd6zmwGmI"
  }
}
```

She states the digest whenever she has it.